**Q: We split our codebase into chunks to stay under 200k tokens. Does that cap still hold on Claude Opus 5.6?**

No. The 200k figure is the context window of Claude Opus 4.5 and Claude Opus 4.1. On Claude Opus 5.6 the window is 1M tokens, and you don't send a beta header to get it.

Before you resize the chunks, recount them. Compared with those two models, Claude Opus 5.6's tokenizer can take up to about 35 percent more tokens for the same text, so counts measured on your old model may be too low. Check any client-side estimates against the platform's token counting feature.